Claude acts as the "aggregator" at Cyera, in the words of Joe Tustin, the company's Principal Technologist for Applied AI. He described it as connected to Cyera's existing Snowflake tables and Salesforce data, all its Google Drive files and all its Slack conversations, along with everything else. Tustin said that placing Claude as the central force between all of these makes it much more powerful.